Editing the Anthropic Computer Use Demo during development rests on two pieces. First, the development `docker run` command mounts the repo inside the Docker container with `-v $(pwd)/computer_use_demo:/home/computeruse/computer_use_demo/`, which makes the files editable from the host. Second, auto reloading comes preconfigured and needs no extra setup. The component with auto reloading is Streamlit, which powers the app for interacting with the agent loop in this anthropics/claude-quickstarts project.